### The `retrying` status in `/mcp`

`retrying` is a status that Claude Code's `/mcp` panel can show in an interactive session for a failed remote Model Context Protocol (MCP) server, one that dropped mid-session and didn't come back in five reconnection attempts. It means you can wait, since Claude Code can keep retrying for up to about a day. To stop the retries, disable the server for the project from `/mcp`.